**Can I continue twice from the same response in a message thread, say to try two follow-up questions?**

No. With message threads (a Messages API beta, header `message-threads-2026-08-12`), each response `id` can serve as `previous_message_id` for one continuation only. A second attempt from an `id` that was already continued returns a 400 error with `error_code` `thread_already_continued`.

Normally the fix is to point the request at the thread's most recent response `id`. There is one case where you can't: the earlier continuation produced a response, but your client never received it and so doesn't know its `id`. Then replay, meaning send the full conversation with `system` and `tools` in a new request that sets `"thread": {"type": "create"}`, and carry on from the `id` it returns.